`agent_toolset_20260401` gives a Claude Managed Agents agent its prebuilt tools and is declared as an object in the agent's `tools` array. The object accepts three fields. Only `type` is required, and its value is the string `"agent_toolset_20260401"`. The optional `default_config` holds settings that apply to every tool in the set, while the optional `configs` lists overrides for individual tools. Because both can be omitted, the smallest valid entry is a single field, and that bare form enables all eight built-in tools, including the two web tools.

```json
{ "type": "agent_toolset_20260401" }
```